**Can we turn off prompt checks once file checks are on?**

*We mostly care about documents. With **Check files** enabled for our Claude Enterprise org, prompt checks seem redundant. OK to disable?*

Keep **Check prompts and tool calls** on. File checks, which are in beta within Inference hooks, don't see a plain text or code file that the Claude app reads itself and sends as text with the message. Pasted text and voice text travel the same way. A prompt check is the only check that can show this text to your AI security server. It has limits too: for a long text, the prompt check might see only part of it, or nothing, so running both checks still leaves a gap.